# How to get a full Claude Code session moving again

Use these steps when Claude Code stops with `Prompt is too long`, shown interactively as `Context limit reached`. The conversation and attachments no longer fit the model's context window.

1. **Free space or start over.** Run `/compact` to condense earlier turns into a summary, or `/clear` to begin fresh.
2. **Watch for `Not enough messages to compact.`** This reply from `/compact` means the conversation is one exchange with no earlier turns to summarize. Run `/clear` and resend with less pasted text or smaller attachments, or cut tool definitions and memory files as in steps 4 and 5.
3. **Measure.** `/context` breaks usage down into system prompt, tools, memory files and messages.
4. **Switch off MCP servers you aren't using.** Their tool definitions leave the context when you run:

   ```text
   /mcp disable <name>
   ```

5. **Slim the memory files.** Shorten large `CLAUDE.md` files, or move instructions into path-scoped rules, which load only when relevant.
6. **Check auto-compact.** This automatic compaction is enabled by default and normally keeps the error from occurring. If you disabled it in `/config` or through `DISABLE_AUTO_COMPACT`, enable it again. If you prefer it off, run `/compact` yourself before the window fills.

One case needs only step 1 and a resend. Before v2.1.304, stopping Claude in the middle of a compaction could end the turn with this error. The conversation is unchanged and is still big enough to need compacting. Run `/compact`, send your message again, and update Claude Code to v2.1.304 or later so that it doesn't recur.